A tax adviser in Leeds has mostly British clients, but one is moving to Dublin and another has started trading in Toronto. He wonders whether a single research tool can handle all three countries.

Revax, the AI tax research assistant listed in the Claude marketplace, describes its reach at two levels. Its listing says that the Revax MCP, its connection to Claude, gives cited answers across 30+ jurisdictions. The core coverage, however, is UK tax. Other countries are supported as additional jurisdictions, including Ireland, the US, Australia, Canada, and New Zealand.

For the adviser, the British work falls within the core, while Ireland and Canada both appear among the named additional jurisdictions. Only those five additional jurisdictions are named, so the listing alone would not confirm coverage for a client elsewhere.